Predicting when an item runs out takes two inputs: dated unit sales, which give its selling rate (velocity), and the quantity on hand, which gives days of cover, the time that stock lasts. Lacking dated sales, an item gets neither a velocity nor a stockout date. Lacking an on-hand count, the selling rate by itself cannot show the run-out point. Either gap earns a flag from the inventory-planner skill in Anthropic's Small Business plugin, which also cannot process any item without a SKU or item ID, because every calculation depends on that identifier.